**Do leaked tool calls and leaked XML tags need separate prompt fixes? We're on Claude Opus 5 and can't turn thinking on.**

One instruction mitigates both:

```text
When you use a tool, you may say a brief sentence first. If no tool can express what the user asked for, say so instead of guessing. Do not include internal or system XML tags in your response.
```

With thinking disabled, Claude Opus 5 occasionally writes a tool call as text, so it never runs, or lets internal XML tags into its visible reply. The instruction has three parts: explicit permission to speak before a tool call, an alternative to forcing a call when no tool fits, and a general rule against internal tags. It is meant for integrations that must keep thinking disabled. Otherwise, thinking enabled at lower effort is the primary mitigation.